The sixty-fifth event stream that clients try to open for one session on a single self-hosted Claude Managed Agents server fails with a `429` error under default settings. Streams opened for the session's threads count toward the same 64, while streams held on another server are counted there. The number comes from `limits.max_streams_per_session` (`CMA_LIMITS__MAX_STREAMS_PER_SESSION`). Raise it to admit more streams, or use `0` to remove the cap.